**Runbook: from a fresh AWS account to a registered Claude federation issuer, using Python and boto3**

This runbook covers the account-level work for Workload Identity Federation (WIF) to the Claude API on the STS path, where workloads call `GetWebIdentityToken` and exchange the AWS-signed token it returns. The end product is a federation issuer, the Anthropic resource that identifies the signer of those tokens.

**1. Turn on the account flag.** Outbound web identity federation is a setting for the whole AWS account, and it starts out disabled. One boto3 call enables it:

```bash
python3 -c "import boto3; boto3.client('iam').enable_outbound_web_identity_federation()"
```

The console equivalent is **Outbound web identity federation** under **IAM > Account settings**. Until the flag is on, `GetWebIdentityToken` calls fail with `OutboundWebIdentityFederationDisabledException`.

**2. Read the issuer URL.** With the flag enabled, print the account's federation information:

```bash
python3 -c "import boto3; print(boto3.client('iam').get_outbound_web_identity_federation_info())"
```

The value you need looks like `https://<uuid>.tokens.sts.global.api.aws`. The **Get Token Issuer URL** field on the same IAM settings page displays it too. Each AWS account has its own URL, so a value copied from a different account is the wrong one.

**3. Register the issuer with Anthropic.** Replace the placeholder with the URL from step 2:

```json
{
  "name": "aws-sts",
  "issuer_url": "https://<uuid>.tokens.sts.global.api.aws",
  "jwks": { "type": "discovery" }
}
```

Set `jwks` to discovery mode as shown. The STS issuer URL exposes a public JWKS (JSON Web Key Set) endpoint, which is why discovery is the right mode for this issuer.